An entry can use only supported fields and still get a Claude API request rejected. The server-side fallback beta applies each `fallbacks` entry's settings to the request and validates the outcome for the model that the entry names. When the outcome isn't valid, the 400 `invalid_request_error` identifies the entry and the overridden field, then explains how to adjust it in `{reason}`: ``the effective fallback request for '{entry}' is invalid with `fallbacks[].{field}` overridden: {reason}``.